**Q: I've barely used AI for my writing. I assume I can't do the "find your own loops" exercise until I have an AI project to analyze?**

You can do it now with a human collaboration. "Now find your own loops" is Part II of the exercises in "The 4D Framework" lesson of Claude Academy's AI Fluency for Creative Work course. It asks you to pick a collaboration of your own, which may be with an AI system, with a human such as an editor, printer, contractor or co-writer, or one of each. In it you look for the Two Nested Loops: the inner loop of describing, evaluating and refining, and the outer loop of deciding what gets handed over and what responsibilities you carry.